A climbing gym's membership agent has a stored key that is substituted in both headers and bodies, and the vendor only ever reads the header. The developer has started fetching the current settings so he can resend them all, fearing a partial change will wipe the rest.

That step is unnecessary. On an `environment_variable` vault credential in Claude Managed Agents (beta), `injection_location` has two booleans, `header` and `body`, naming the request parts where the placeholder becomes the real secret. Updates merge field by field, so this turns off the body and leaves `header` as it was:

```json
{"injection_location": {"body": false}}
```

One limit applies: at least one location must remain enabled. Sent to a credential whose `header` is already false, the same update would disable both and fail with a 400 error, as would a create request with both set to false.